Although `read:compliance_org_data` is a Compliance API scope, it also works through Claude's Admin API, where it reaches data that identifies members. A Compliance Access Key with the scope reads the organization's plugins and plugin marketplaces, including members' personal plugins and their files. It reads the organization's connectors and members' connector requests as well (in beta). User IDs appear in these reads, and some also carry names and email addresses.